Fatima, an event planner, migrated Claude Desktop from her company's cloud provider to Claude Enterprise and expected her projects to remain purely local. She learns that they have moved to her Claude account and asks IT whether her venue files went with them.

The cause is **Chat and Cowork unified**. When it is on for a user, Claude Desktop also moves that user's local projects to their Claude account, migrated projects included. What goes to the account is a project's details, such as its name, description and instructions. Its folders, files and sessions stay on the computer, so the project move left Fatima's venue files where they were.

With the same setting on, Claude Desktop can also move her scheduled tasks in the Claude tab to the cloud. That move happens in the background, without asking her first.